**The `Background this session?` dialog in Claude Code**

`Background this session?` is a dialog that can appear after pressing `←` to send a Claude Code session to the background, where agent view (research preview) lists it. The dialog means that the session has in-flight background work that would stop or be interrupted. Run `/tasks` to see everything that's running. Then either confirm to background the session anyway, or choose `Stay` to let the work finish first.